**The `format` field in evaluation test cases**

The `format` field states the expected output format of a test case in the evaluation dataset used in the Claude Academy course "Claude with Google Cloud's Vertex AI". The code grader, which checks generated code for valid syntax, reads it to know which validator to use. Every test case needs one:

```json
{
    "task": "Create a Python function to validate an AWS IAM username",
    "format": "python"
}
```

Adding the field to the example output structure in the dataset generation prompt gets it included automatically.